**Thinking, text, then a tool request in one Claude turn**

A response that asks for a tool can hold more than the request. Asked about an outdoor dinner in Paris, Claude Sonnet 5.5 with `thinking={"type": "adaptive", "display": "summarized"}` and effort `"xhigh"` returned three blocks in this order: signed reasoning about needing the weather, a short message listing what it would check (rain, temperature, wind and the trend), and a call to the `weather` tool with input `{'location': 'Paris, France'}`. The stop reason was `tool_use`. This output comes from the single-tool weather example of the Claude Cookbook notebook "Extended thinking with tool use", which uses the Anthropic Python SDK.